A microbiologist starting her own lab has a project idea but cannot tell what kind of project it is. The Optimization Function Selection skill in Anthropic's bio-research plugin opens with Phase 1, Project Categorization, allotted 5 minutes, in which Claude should determine the project type through three questions.

The first asks for the primary goal: A, understand how biology works; B, enable new experiments or capabilities; C, solve a practical problem; or D, something else. The second asks what success would look like in 3-5 years, in 1-2 sentences. The third asks who cares if it succeeds: academic researchers in the subfield, the broader scientific community, clinicians or practitioners, industry partners or companies, the general public or specific communities, or all of the above.

From her answers, Claude should help identify the right optimization function, meaning the metrics by which the project is judged.